# Practice Problems: Judging Managed Agents Designs

These problems concern Claude Managed Agents (beta). In a multiagent session, a coordinator agent delegates to subagents, and each agent runs in its own thread.

**Problem 1.** A coordinator had a subagent catalog a folder of product photos' captions. Later it needs to know which captions mention color. Must it brief a new subagent from the start?

*Answer:* No. Threads persist, so a follow-up can go to the subagent called earlier, which retains its prior turns.

**Problem 2.** A publisher asks for a team made of a researcher, a copy editor and a layout helper. The team handles one article at a time. A developer sets `workflows: {"type": "disabled"}`, reasoning that single-item work needs no dynamic workflows. Is that right?

*Answer:* No. A team of helpers or specialists that the user requests keeps workflows on, even when it works item by item. Turning them off is reserved for one agent that delegates a single question's reading to copies of itself.

**Problem 3.** A history Q&A agent answers one question at a time and cites passages. Such an agent should not have its answers re-checked by another model call or session. The developer adds a string search confirming that each quote appears verbatim in the cited text, and returns failing answers to the same session up to twice. Is this allowed?

*Answer:* Yes. The check lives in application code and calls no model, and sending a failed answer back to the same session is acceptable a few times at most. An unbounded retry would not be.

**Problem 4.** The same agent consults an advisor partway through a turn. Does that break the rule against extra passes?

*Answer:* It does not. A mid-turn advisor is a design choice of its own and is not treated as an additional pass.